The binder-gauntlet skill, part of Anthropic's anthropics/life-sciences repository, tells Claude to budget compute explicitly: time one complex prediction per structure predictor, then multiply. Its worked figure concerns check A1, the re-prediction of each binder–target complex with predictors outside the design objective. For 30 designs × 2 predictors × 3 seeds, A1 comes to about 180 complex predictions, plus the monomer refolds and controls. Running checks A6–A9 on 10 leads roughly doubles that, whereas Part B, the developability profile, takes CPU-minutes.